# How to Work an Incoming Page with the Rootly Plugin for Claude

The Rootly plugin in the Claude plugin marketplace includes several components for incident response. One workable order for using four of them, starting from the moment an on-call engineer is paged, is set out below.

**1. Triage the alert.** Use `alert` with the short ID of the Rootly alert. It is meant for the moment a page comes in, and it pulls four things: the alert record, its event timeline, related alerts in the same group, and any incident that the alert is attached to.

**2. Summarize the incident for stakeholders.** Use `brief` to generate a concise stakeholder brief. The result is an executive summary that gives key details, impact, timeline and current status.

**3. Send a status update.** For an active incident, `announce` drafts a stakeholder-facing status update. Nothing is posted until you explicitly confirm it. According to the plugin's listing, this is useful for incident commanders who push public-status-page or internal updates.

**4. Record follow-ups.** `action` manages incident action items from the terminal and is intended for capturing follow-up work. It has two subcommands:

```
list
add <incident> "<summary>"
```

`add` creates an action item on the named incident, with the quoted text as its summary. `list` shows your own open action items, and it is the default when no subcommand is given.